No Claude Fable model, no Claude Mythos model, and no Claude Opus 5.6 appears among the Azure-hosted models on Microsoft Foundry that have preserved thinking (the rules on reusing reasoning sent back from past turns). The Azure hosting covers Claude Haiku 5.5, Claude Sonnet 5.5, Claude Sonnet 5.6, and Claude Opus 5.5. A developer who needs the feature in the Messages API with Claude Fable 5.2 or 5.1, Claude Mythos 5.2 or 5.1, or Claude Opus 5.6 finds those five, along with the other four, under Microsoft Foundry (hosted on Anthropic).